To learn whether his changelog plugin helps at all, Luis has been uninstalling it, repeating his prompts by hand, and comparing the answers in a spreadsheet.

Claude Code's `claude plugin eval` command (v2.1.269 or later) makes that comparison for him. By default it runs each case both with the plugin and without it. The runs without it are the no-plugin baseline, and the `Δ` figure compares the plugin's runs against that baseline.

To inspect the baseline runs, Luis requests JSON, putting the target before the flag, and looks under `cases[].arms.without`:

```bash
claude plugin eval . --json
```

When he only wants scores with the plugin loaded, he skips the baseline runs:

```bash
claude plugin eval . --ablation none
```

Every eval run is a real model call on his account, counted against his plan's usage or his API bill.